**`CREW_APP_ID`, `CREW_APP_KEY` and `CREW_APP_SLUG`**

`CREW_APP_ID` and `CREW_APP_KEY` are the secrets that hold the id and key of the GitHub App behind the hard gate (`gate.yml`) in Anthropic's pr-review-crew quickstart, the option that lets your own App set the `review-crew / people` check. Both belong to an environment named `crew-gate`, which only the default branch may use. The App's slug goes in a variable, `CREW_APP_SLUG`. The App itself needs checks write and pull requests read permissions, and it must be installed.